Curators at a national museum paste catalog records into claude.ai by hand. The catalog already has a Model Context Protocol (MCP) server, but it lives on the museum's internal network, where Claude can't reach it.

On the Claude Enterprise plan, an MCP tunnel closes that gap. The tunnel lets the museum add its private MCP server to claude.ai as a custom connector, and members of the organization can then use the server from their chats. Anthropic has to turn tunnels on for the organization first.

The museum's developer also wants a nightly script that reaches the catalog through the Messages API. The claude.ai tunnel doesn't cover that use. Calling the same server from the Messages API or from Claude Managed Agents takes a separate MCP tunnel, set up on Claude Platform.